# How to build a trip-planning agent with several strict tools

Strict tool use on the Claude API validates tool parameters against JSON Schema. For a multistep agent, turn it on in each tool definition. This Python SDK request gives `claude-opus-5-6` two strict tools:

```python
client = Anthropic()
response = client.messages.create(
    model="claude-opus-5-6",
    max_tokens=1024,
    messages=[
        {
            "role": "user",
            "content": "Help me plan a trip from New York to Paris for 2 people, departing June 1, 2026",
        }
    ],
    tools=[
        {
            "name": "search_flights",
            "strict": True,
            "input_schema": {
                "type": "object",
                "properties": {
                    "origin": {"type": "string"},
                    "destination": {"type": "string"},
                    "departure_date": {"type": "string", "format": "date"},
                    "travelers": {"type": "integer", "enum": [1, 2, 3, 4, 5, 6]},
                },
                "required": ["origin", "destination", "departure_date"],
                "additionalProperties": False,
            },
        },
        {
            "name": "search_hotels",
            "strict": True,
            "input_schema": {
                "type": "object",
                "properties": {
                    "city": {"type": "string"},
                    "check_in": {"type": "string", "format": "date"},
                    "guests": {"type": "integer", "enum": [1, 2, 3, 4]},
                },
                "required": ["city", "check_in"],
                "additionalProperties": False,
            },
        },
    ],
)
```

1. **Give every tool a full definition.** Both tools carry `"strict": True`, a separate `input_schema`, a `required` list and `"additionalProperties": False`.
2. **Constrain the values.** Dates such as `check_in` are strings with `"format": "date"`. Counts are integers restricted by `enum`, which limits `guests` to 1, 2, 3 or 4.
3. **Decide what is optional.** `travelers` and `guests` are omitted from `required`, so a valid call can leave them out.
4. **Don't assume a number of calls.** A call might fail its schema or name a client tool that you didn't send. Models later than Claude 5.5 can then return fewer calls than you anticipated, with no error.
5. **Allow for effects on thinking.** Following such a call, unreturned thinking can be counted against the output token limit, and later thinking blocks might be absent from the response.